Every time a new teammate joins a veterinary clinic's scheduling project, he asks in chat which agent ID and environment ID to use. The team defines its Claude Managed Agents resources as files and syncs them with `ant apply`, the `ant` CLI command that creates and updates them.

The answer is already in the repository. The first `ant apply` run writes `claude-lock.json` in the directory where the command runs, and the file should be committed. Each key under `resources` is a file's path as the plan prints it, and the entry's `id` field holds that resource's ID. A shell with `jq` can read both values:

```sh
AGENT_ID=$(jq -r '.resources["./agents/summarizer.md"].id' claude-lock.json)
ENV_ID=$(jq -r '.resources["./environments/cloud.yaml"].id' claude-lock.json)
```

The key has to match the printed path, including the leading `./` shown here. The two variables can then be passed to `ant beta:sessions create`.